**Self-check: true or false about Claude Managed Agents**

**1. A session's agent must complete every task alone.**
False. Multiagent orchestration allows it to pass work to other agents, as subagents or in workflows. It can also consult an advisor model.

**2. A dynamic workflow is a program that the developer writes ahead of time.**
False. The agent writes it. The program runs many agents in the background and combines what they return.

**3. All agents in a multiagent session share a single thread.**
False. Each agent works in its own session thread. You can list, stream, interrupt and archive these threads.

**4. An agent can reply to you while one of its tool calls is still running.**
True, with async tools in Claude Managed Agents. They let the agent continue its work and respond to your messages during tool calls.

**5. The GitHub MCP server is the only way for a session to use GitHub.**
False. GitHub access takes two forms. Repositories can be mounted in the sandbox, and the GitHub MCP server serves for pull requests.

**Apply it.** A team asks an agent to audit forty modules of a repository for a deprecated function and propose one fix. Which features are involved? The repository is mounted in the sandbox so that the code is available. The agent can write a dynamic workflow that runs many agents over the modules and merges their findings. The GitHub MCP server handles the pull request that carries the fix.